**Month-based milestones in SEP-3398**

SEP-3398, the Release Cycle Updates proposal for the Model Context Protocol (MCP) accepted on 2026-10-14, states every release milestone in months relative to the release. For example, SDK beta falls 1.5 months before release and hard freeze begins 1 month before release. Using one unit throughout makes the timeline easier to compare. The month figures are not the exact deadlines: those appear in the calendar published for each cycle.